A project lead scanning a crowded board wants to tell a defect from a feature request at a glance, without reading each card. Her designer needs to choose symbols and sizes and checks the Canopy build plan, the specification for a JIRA-like app in Anthropic's archived riv2025-long-horizon-coding-agent-demo repository. Canopy uses the Lucide React icon library at 20px by default, with 16px as the small size, 24px as the large size and a 2px stroke width. Issue types get custom colored circles carrying either the type's initial or a specific icon. Epic is a lightning bolt, Story is a bookmark, Bug is a bug icon, Task is a checkbox and Sub-task is a smaller checkbox. Task and Sub-task therefore share a shape and differ in size.